An omitted image in the MCP connector (beta) of the Claude Messages API doesn't stop the response. When the API leaves out a picture returned by a Model Context Protocol (MCP) tool, it puts a `text` block in that spot, visible to both Claude and your code, stating that an image was left out. That message has no fixed wording and can change, so don't match on its text. Read a block's `type` first and treat it as an image only when the type says so.